**How does tool search avoid a cache miss?**

*Experienced with prompt caching on the Claude API, and I know modifying tool definitions invalidates everything. Mechanically, why is a tool found by the tool search tool an exception?*

The answer lies in where the definition goes. A tool deferred with `defer_loading` is left out of the system-prompt prefix from the start. Once tool search discovers it, its definition is appended inline to the conversation history as a `tool_reference` block. Nothing is inserted into the prefix, so the cached portion still matches.

On Claude 5.5 and earlier models, grammar caching for strict mode survives too. The grammar is built from the full list of tools, deferred or not, so loading a tool dynamically doesn't disturb it.